A fresh session with the prior findings fed in is the design for a scheduled Claude Agent SDK job that needs only what the last run reported. The Claude Cookbook scheduled repository reviewer recipe illustrates it with a TODO-debt tracker that says which of last week's items are still open. The finding ids in the reply carry everything the comparison needs, each cycle judges the code fresh, and there is no saved session that could go stale or missing between cycles.